**Q: My auth provider definitely supports PKCE, yet MCP clients refuse to connect. What am I missing?**

Open the provider's real metadata document and look for `code_challenge_methods_supported`. An authorization server used for the Model Context Protocol (MCP) must serve metadata through RFC 8414 (OAuth 2.0 Authorization Server Metadata) or OpenID Connect Discovery, and that metadata must contain this value:

```json
"code_challenge_methods_supported": ["S256"]
```

Some products support PKCE, the code challenge and verifier used in the authorization flow, but leave the value out of their metadata. An MCP client must refuse to proceed when it is absent, so clients that follow the specification won't connect even though PKCE works. Check the actual document before you settle on an authorization server.